**`max_budget_usd` in the Python Agent SDK**

`max_budget_usd` is a `float | None` option of `ClaudeAgentOptions` in the Claude Agent SDK for Python, with the default `None`. It stops the query when the client-side cost estimate reaches the given value in US dollars. The estimate can pass that value, so the setting should leave headroom. Only the call's own spend counts toward it, and totals restored from a resumed session don't.

```python
from claude_agent_sdk import ClaudeAgentOptions

options = ClaudeAgentOptions(max_budget_usd=2.0)
```